Omitting `thinking` from a Claude request that ends in a refusal leaves an opening for the retry that redeems the fallback credit token (beta) on another model. The opening closes if that retry also drops a field the fallback model rejects, such as `output_config.task_budget`, which tokens from `server-side-fallback-2026-07-01` requests permit. Otherwise the retry can state that thinking is off by sending this value in its `thinking` field:

```json
{"type": "disabled"}
```